**`anthropic-version` header on List RBAC Groups**

`anthropic-version` is a request header that the Claude API's List RBAC Groups endpoint, `GET /v1/organizations/rbac_groups`, accepts as an optional string. Anthropic's example request for this endpoint sets it to `2026-10-21`. The endpoint lists the RBAC Groups in a Claude Enterprise tenant and is available to Claude Enterprise organizations only. In curl, the header is passed with the `-H` flag:

```bash
-H 'anthropic-version: 2026-10-21'
```